**Questions and answers: human review and post-deployment monitoring of life sciences AI**

These answers reflect Anthropic's Enterprise AI Transformation Guide for Life Sciences.

**Must a person verify every AI output?**
The guide leaves that line to an organization's quality standards. These standards set review requirements and accuracy thresholds, and they define when outputs need human verification and when they can proceed.

**Where do quality standards fit?**
They are one of four key components of an AI governance framework, along with access controls, usage guidelines, and compliance protocols. Anthropic says a good framework enables innovation while managing risk, using policies that balance protection with productivity. It also argues that prioritizing governance earlier makes an AI program more durable.

**What does the EU AI Act expect of human oversight?**
For systems that the Act classifies as "high-risk," the guide says oversight has to be built into the architecture. People must be able to interpret outputs and override them when needed, and they must be trained for it.

**Do obligations end at deployment?**
They do not, under either regime that the guide describes. High-risk systems under the EU AI Act need robustness, accuracy, and cybersecurity appropriate to that class, with monitoring after deployment. For FDA oversight of AI that qualifies as a medical device, the key considerations include post-market surveillance, adverse-event reporting, and managing modifications under a predetermined change control plan. The same list also contains pre-market submission requirements, clinical validation, and labeling.

**Which governance component deals with rules from several jurisdictions?**
Compliance protocols do. The guide describes them as meeting regulatory requirements across jurisdictions, from GDPR to FDA regulations and GxP (Good Practice) standards.